**Following JSON as it streams in Ruby**

JSON can arrive in fragments such as `' there"'`, which build up to a string like `'{"message": "Hello, there"'`. For every JSON `content_block_delta` that the API sends, the Anthropic Ruby SDK emits an event with the latest fragment in `partial_json` and the accumulated string in `snapshot`. To catch it while iterating a `MessageStream`, match on `Anthropic::Streaming::InputJsonEvent`.

```ruby
# stream comes from client.messages.stream
stream.each do |event|
  print(event.partial_json) if event.is_a?(Anthropic::Streaming::InputJsonEvent)
end
```